A developer at an agricultural sensor company has just rerun setup to replace the setup-created certificate authority (CA) on a Claude Enterprise MCP tunnel. He is ready to ask an Owner to revoke the old CA, but he has no proof yet that the new CA and server certificate belong together.

The next step checks that the stored CA signed the stored server certificate. On Docker Compose, from the deployment directory:

```bash
sudo openssl verify -no-CApath -no-CAstore -CAfile data/ca.crt data/tls.crt
```

On Helm, the same `openssl verify` check runs against `ca.crt` and `tls.crt` decoded from the `mcp-tunnel` Secret.

He continues only when the check prints `OK`. With any other result he revokes nothing. Revoking a CA makes requests fail immediately on every install that still uses it, until an Owner adds it again or it is replaced.